A backend developer adds a log line to print how many tokens her agent may spend on reasoning, and the service crashes at startup with `AttributeError`. She built the object by calling a class, so she read the value with a dot.

The `ThinkingConfig` classes in the Python Agent SDK, which control extended thinking, are `TypedDict` classes. At runtime they are plain dicts, even when created by calling `ThinkingConfigEnabled` like a constructor. Their fields are read with square brackets:

```python
from claude_agent_sdk import ThinkingConfigEnabled

config = ThinkingConfigEnabled(type="enabled", budget_tokens=20000)
print(config["budget_tokens"])  # 20000
# config.budget_tokens would raise AttributeError
```

The same bracket access applies to `ThinkingConfigAdaptive` and `ThinkingConfigDisabled`, and to configs written directly as dict literals.